In a slide-deck builder, the tool loop glues strings together for convenience. When a presenter types "use the blue theme" at the moment a status reminder is due, both sentences go to Claude Sonnet 5.5 in one block.

They need separating. Claude Sonnet 5.5 is trained to resist prompt injection, or malicious instructions arriving through tool results, and it sometimes misreads a genuine mid-task message as one. A notice from the harness (the code running the loop) and the user's words should never share a block. The layout that avoids the misread is:

1. The user message carries the `tool_result` blocks.
2. The presenter's words follow as a text block after the last `tool_result`, in that same user message.
3. The reminder comes afterward, in its own mid-conversation system message.